**One user message, two turns on the dashboard**

*We count `anthropic.session.turn` spans as "replies per message" for our Claude Managed Agents app. The ratio goes above 1 whenever our own tool gets used. Why?*

A custom tool call divides the work across two turns. In an OpenTelemetry trace, using a custom tool named `list_issues` as the example, the order is:

1. The model asks for `list_issues`, and the first turn ends with the stop reason `requires_action`.
2. The SDK's session tool runner runs the tool, recorded as `anthropic.custom_tool_use list_issues`. Spans from your own code can sit inside it.
3. The runner sends the result by calling `sessions.events.send`.
4. A second `anthropic.session.turn` span starts with that result.

Turn spans therefore don't map one to one onto user messages.